**Q: There's no Beta badge on our tunnel's page in claude.ai, so it can't be one of the research preview ones, correct?**

The missing badge doesn't settle it. An MCP (Model Context Protocol) tunnel in claude.ai is a research preview tunnel when any one of these is true of its page:

- It shows a **Beta** badge.
- It shows **Beta token**.
- It has no **Connect tokens** section.

Look at the page again for the other two signs. If **Beta token** appears or **Connect tokens** is absent, you have a research preview tunnel. In that case, your organization needs to ask its Anthropic account team for access to Claude Enterprise MCP tunnels before upgrading.